**Q: What steps does the spreadsheet skill in Anthropic's Excel demo have Claude follow, start to finish?**

The xlsx skill in the excel-demo of the anthropics/claude-agent-sdk-demos repository sets out a common workflow of six steps:

1. Choose a tool: pandas for data, openpyxl for formulas and formatting.
2. Create a new workbook or load an existing file.
3. Modify it by adding or editing data, formulas and formatting.
4. Save it to a file.
5. Recalculate formulas with the skill's `recalc.py` script.
6. Verify the result and fix any errors.

Step 5 is marked mandatory whenever the workbook uses formulas. The command is:

```bash
python recalc.py output.xlsx
```

The script returns JSON with error details, which step 6 uses to find what needs fixing before recalculating again.